**Relinking a customer whose connection ended**

A developer who wants a former customer to pay for Claude API usage again through Linked billing (beta) doesn't need a new profile for them, since the existing one can be used for the new link. This applies when the app still exists and the earlier connection ended without a replacement. Such customers can be recognized on the developer's User profiles page, where their profile shows the status **Unlinked**.